Skills, as described in Anthropic's Founder's Playbook, can codify a founder's recurring workflows into reusable routines that Claude runs the same way every time. The playbook's two examples are "how I audit a commercial lease" and "how I triage a patient intake form." It claims that over months the domain knowledge a founder captures with Claude becomes a proprietary knowledge substrate that no generalist AI can match.